# How Claude Desktop follows a connected folder to a new location

A Claude session that runs in the cloud can work with a folder on your own computer once you connect that folder to it. Claude reaches the folder by its location. A rename or a move changes that location, and Claude then no longer finds the folder where it was connected.

Claude Desktop can repair the link on a Mac running macOS 14 or later. It locates the folder at its new place and shows a prompt asking whether the folder should stay connected to the session, which saves you from connecting it a second time.

## Version requirements

The required version depends on who hosts the session. Cloud sessions hosted by Anthropic get the prompt in Claude Desktop 6.6395.0 or later. An organization that hosts sessions on its own servers needs a newer version than that.

## What triggers the prompt

The prompt is tied to Claude's next use of the folder, and the trigger also differs by host. Normally it appears the next time Claude runs a shell command in a session that uses the folder. On an organization's own servers, it appears instead when Claude is unable to list, read, or save files in the folder.

## The two conditions

Claude Desktop asks only when both of these hold: it can tell that the folder it found is the same folder, and it can display the old and new locations in full. If it doesn't ask, Claude can't reach the folder. The remedy is to connect the folder to the session again from its new location.